Budgets, effort, model choice and multi-model architectures make up the tradeoff group of Claude API cost levers. Each one can cut spend, and each one can also lower the quality of results. A proposal to use any of them is therefore presented together with its measured quality cost, and the change is applied only after the person who owns the workload explicitly accepts that cost. Accuracy is never given up silently for a lower bill. Published tradeoff curves supply only a range, because the real quality cost for a project is unknown until its eval runs.